**`inMeetingBreakoutRoomController` (Zoom Android Meeting SDK)**

`inMeetingBreakoutRoomController` is the property of the meeting service that gives a Kotlin app the breakout room controller in the Zoom Android Meeting SDK. The Zoom plugin's breakout rooms reference reaches it from `ZoomSDK.getInstance()` through `meetingService`. The controller then supplies two helpers: `getCreatorHelper()` returns the one for creating rooms, and `getAdminHelper()` returns the one for managing rooms.

```kotlin
import us.zoom.sdk.ZoomSDK

val zoomSDK = ZoomSDK.getInstance()
val meetingService = zoomSDK.meetingService
val boController = meetingService?.inMeetingBreakoutRoomController
```